**Claude Tag conversation history is separate from the Claude web app**

Claude Tag keeps Slack conversations apart from your Claude history. A conversation started in Slack is not visible in your Claude chat history at claude.ai/recents, and a conversation started in the Claude web app is not accessible in Slack. Each platform maintains its own history. Claude Tag is the integration for working with @Claude inside Slack, and it is available in beta on Team and Enterprise plans.